`but its shell has moved to` is a fragment of a message that Claude Code shows from `/code-review ultra` or `/ultrareview`. It indicates that the session's shell has moved to a different location. The fix is to start a new Claude Code session in the repository you want reviewed, and then run the review command from that new session.